**How do I fetch one Managed Agents memory store when I'm running on Amazon Bedrock? I only need a single store, not all of them.**

Send a `GET` request to the beta endpoint `/anthropic/v1/memory_stores/{memory_store_id}`. This is the Retrieve a Memory Store operation of the Claude API on Amazon Bedrock. Replace `{memory_store_id}` with the ID of the store you want, which begins with `memstore_`. A memory store is a named container for agent memories, and the call returns that one store as an object.

```
GET /anthropic/v1/memory_stores/memstore_01Wf3kQ8tZxB2mVr7HcJ4aNd
```

Note the `/anthropic` segment at the start of the path on Bedrock, and keep in mind that the endpoint is in beta.